When an iOS app using the Zoom Meeting SDK receives delegate callbacks late or not at all, there are two things to examine: the order of calls and object lifetime. Registration of delegates has to come ahead of the join/start call, and coordinator and service objects must not be deallocated during lifecycle transitions. Both recommendations appear in "iOS Common Issues", the guide included in the partner-built Zoom plugin in Anthropic's knowledge-work-plugins GitHub repository.